**Scripting the Keycloak realm checks for self-hosted Claude Managed Agents. What has to be in place for each tool call?**

Two things: a new session, and a vault credential with every scope. Both apply to every call in the test run, so your script can't open one session at the start and keep using it.

A single test involves making a change in the realm, having the test agent call a tool, undoing the change, and making the same call again, which must work. Those are two calls, so they take two sessions. The role removal test runs once per role, which adds two more sessions for each role. The expected result of each change appears in that session's deployment log.